Dana writes the client for an invoicing tool exposed over MCP. Her code shows a green tick whenever a background job finishes, and one morning an accountant reports a tick on a job whose output was an error from the tool.

The explanation lies in how the MCP Tasks Extension defines success. SEP-2663 (created 2026-04-27, Final, preserved as a historical record while the current specification governs) lets a server run a `tools/call` request as a task that the client polls with `tasks/get`. The `completed` status means the request finished successfully and its output is available in the `result` field. That category includes tool calls whose results carry `isError: true`.

So `completed` alone does not tell Dana that the tool was happy. Her client should read `result` and check for `isError: true` before deciding which icon to show the accountant.